Claude Haiku 4.5 and Claude Sonnet 4.5 have the same version number, yet Anthropic documents them separately, and Claude Sonnet 4.6 gets a third document. Details on Claude Haiku 4.5 are at https://www.anthropic.com/claude-haiku-4-5-system-card, on Claude Sonnet 4.5 at https://www.anthropic.com/claude-sonnet-4-5-system-card, and on Claude Sonnet 4.6 at https://www.anthropic.com/claude-sonnet-4-6-system-card. Each link opens that model's individual system card, such as the Claude Sonnet 4.6 System Card.